A user running several ElevenAgents voice or chat agents may want to see how their configurations differ, copy the best-performing one and then deploy it. Each of those steps is available from a Claude chat: comparing configurations, duplicating top performers and obtaining a shareable widget link for deployment. The Claude marketplace lists these functions under the ElevenLabs plugin, which connects Claude to an ElevenLabs workspace.